**We like our release tags to say "Release 1.0.0" in the annotation. Can the Claude Code plugin tagging command write custom text, ideally without me retyping the version each time?**

Use the `-m, --message <msg>` flag of `claude plugin tag`, which sets the annotation message of the git tag. Inside the message, `%s` stands for the version, so one command works for every release:

```bash
claude plugin tag plugins/formatter -m "Release %s"
```

For version 1.0.0, the annotation reads `Release 1.0.0`. If you omit the flag, the message defaults to `<name> <version>`, which for this plugin is `formatter 1.0.0`. The flag sets the annotation text, while the tag's name follows the pattern `<name>--v<version>`, here `formatter--v1.0.0`.